**Printing Claude SDK spans in my terminal while debugging**

*Hi all! I don't have a tracing backend running yet and honestly don't want one today. Can my C# console app simply dump the Anthropic SDK's OpenTelemetry spans to the screen so I can look at them?*

Yes, the console exporter does that. Build a tracer provider that subscribes to the SDK's source and add the exporter:

```csharp
using Anthropic;
using OpenTelemetry;
using OpenTelemetry.Trace;

using var tracerProvider = Sdk.CreateTracerProviderBuilder()
    .AddSource("com.anthropic.sdk.csharp*")
    .AddConsoleExporter()
    .Build();

AnthropicClient client = new();
```

`AddSource("com.anthropic.sdk.csharp*")` selects the spans of the Anthropic C# SDK, and `AddConsoleExporter()` prints each one to the console. The client is created with a plain `new()`. Register the provider before the first call that should be traced, as the order above does.